How much storage does it take to remember the state of Anthropic's entire access-event history for an organization? A developer at a car-wash booking app assumes he needs a full snapshot every time.

Claude Platform's Access Transparency transparency log (beta, read through the Compliance API) summarizes its state in a checkpoint, a short text document. It states three things:

1. the log's origin, `axt.anthropic.com/<your organization UUID>`
2. the log's current size
3. the root hash of the log's Merkle tree, which commits to every leaf (each leaf is one serialized event)

Anthropic publishes a new checkpoint whenever the log grows, and each one carries a signature from one or more of the log's signing keys, so his code should be ready for several signatures. He stores the last checkpoint he verified somewhere durable and uses it to check the history on later runs.